Running the sandbox yourself changes how persistent documents reach an agent in Claude Managed Agents. No live mount exists; a local copy of every attached memory store (beta) is placed in the sandbox ahead of the agent's tool execution and then stays synchronized with the store. Check the platform first, because sessions on self-hosted environments have no memory store support on Claude Platform on AWS or Claude Models on Google Cloud (Anthropic managed). Where it is supported, the component that downloads and syncs is the developer's environment worker.